`modernize-verify` is the independent-proof command of the code-modernization plugin in anthropics/claude-plugins-official, listed in the changelog for version 1.0.0. It gathers evidence in three ways: it re-runs the tests from clean, it re-runs the user's own canary, and it tries inputs that nobody used. The command serves the plugin's stated goal of proving that the new code behaves like the old.